**Q: I set `disableBundledSkills` in Claude Code, but `/auto-mode-setup` is still there. How do I disable it completely?**

`disableBundledSkills` doesn't turn it off, because `/auto-mode-setup` is a built-in command rather than a bundled skill. A `skillOverrides` entry still applies to it. Add this to `~/.claude/settings.json`:

```json
{
  "skillOverrides": {
    "auto-mode-setup": "off"
  }
}
```

This turns off both the command, which drafts `autoMode.environment` entries for the auto mode classifier, and the "Teach auto mode about your environment?" dialog that offers to run it. If only the offer bothers you, select **Don't show again** in that dialog instead, which leaves the command available.